**How much does one edit cost the cache?**

It depends on how early in the prompt the edit lands. New message content on the Claude API spares cached tools and system, a revised system prompt spares only the tools, and a reordered tool list spares nothing. Adding or removing a tool definition, or moving to another model, also discards everything, and no other change does that on every model. The pattern comes from a cache organized in three tiers (tools, then system, then messages) where damage runs downward only. This rule is the invalidation hierarchy.